Event subscriptions and the OAuth install point at different ports when a Zoom Rivet app runs both a `ChatbotClient` and a `TeamChatClient`. According to the operational notes of the Multi-Client Pattern in the Zoom plugin's rivet-sdk skill, the OAuth install flow for Team Chat should be completed against the Team Chat client's port, `TEAMCHAT_PORT`. Subscriptions for chatbot events should target the endpoint on the chatbot client's port, `CHATBOT_PORT`.